`compliance-check` is a skill included in the Legal plugin for Claude. It runs a compliance check on a proposed action, a product feature or a business initiative. The check surfaces three things: the applicable regulations, the required approvals and the risk areas. The plugin's listing says that all outputs should be reviewed by licensed attorneys.